**What is Plintify in the Claude marketplace?**

Plintify is a plugin for Claude, listed in the Claude marketplace on claude.com. Its subject is the craft of Italian construction documentation; the listing, written in Italian, calls this "Il mestiere della documentazione edile italiana per Claude". The listing also says that the documents it produces come "con la veste dei documenti di chi li emette", meaning in the style and format of whoever issues them. A document therefore takes on the look of its issuer's own paperwork. The marketplace page offers an "Add to Claude" link for the plugin.